`ant auth print-credentials --access-token` is an `ant` CLI command that prints an access token for the Claude API. The token it outputs is the one belonging to the CLI's active profile, meaning the profile currently in use.

```bash
ant auth print-credentials --access-token
```

The printed value can be sent as a bearer token in the `Authorization` header of a request made with `curl` or another HTTP client.